A developer building a recipe-suggestion app handles Claude API failures by reading the error text: if the message contains "rate", the app waits, and if it contains "not found", it logs a bug. The list of substrings keeps growing, and nobody trusts it.

The Claude API SDKs provide typed exception classes for this job, and they should always be used in place of string matching on error messages. Each HTTP status code maps to a specific class in the SDK. In the Python SDK, a 404 raises `anthropic.NotFoundError` and a 429 raises `anthropic.RateLimitError`, so the code can branch on the class:

```python
try:
    msg = client.messages.create(...)
except anthropic.NotFoundError as e:     # 404
    ...
except anthropic.RateLimitError as e:    # 429
    ...
```

Class names vary by language. A 429 is `RateLimitException` in the Java SDK and `AnthropicRateLimitException` in the C# SDK.